**Edit connection dialog for a Claude Tag custom connector**

The **Edit connection** dialog narrows a saved Claude Tag custom connector's credential by HTTP method and path. A custom connector is the connection that an admin adds for a service missing from the **Add a connector** list. The narrowing is available after saving, where the credential has an allow rule. To open the dialog, go to the connector's page and select **Edit** in the credential's row menu.